**`with_options(timeout=...)` for streaming requests (Anthropic Python SDK)**

`with_options()` with a `timeout` argument changes the no-data limit of one streaming request in the Anthropic Python SDK. By default, a Claude API stream that has started fails after 5 minutes without data. Passing `None` removes that limit. The per-request form leaves other calls alone, whereas a `timeout` set on the client also changes the limit for non-streaming requests.

```python
from anthropic import Anthropic

client = Anthropic()

stream = client.with_options(timeout=None).messages.create(
    max_tokens=1024,
    messages=[{"role": "user", "content": "Hello, Claude"}],
    model="claude-opus-5-6",
    stream=True,
)
```